Three price points trace the path of one triage agent handling 20 issues on Claude Sonnet 5: $3.36 USD, $0.57 USD and $0.42 USD per run. End to end, Anthropic reports an 88% saving, or 87.5% before rounding the means. The first step came from turning on prompt caching. The second came from resizing images and using tool search, which also took 21% off the long variant, lowering its cached run from $1.38 USD to $1.09 USD. That pair of techniques is called input trimming.